**Rotating the signing secret of an MCP webhook**

Swapping a webhook's signing secret shouldn't break deliveries that are already on their way. The MCP Events Extension (SEP-3415, created 2026-10-05) handles this by saying the server SHOULD sign with both the previous and the replacement secret for a brief grace period, following Standard Webhooks multi-signature, so either one verifies. The client starts the rotation with an ordinary refresh: it calls `events/subscribe` with the same subscription key and puts the new value in `delivery.secret`, which overwrites the old one.